**Enterprise Frontier Safeguards: release status and terms**

*Q: A colleague told me Enterprise Frontier Safeguards is generally available. Is that right, and what terms cover it?*

Your colleague has the status wrong: Enterprise Frontier Safeguards (EFS) is in beta. Its availability is governed by your agreement with Anthropic. Examples of such agreements are the Internal use only terms, the Commercial Terms of Service (https://www.anthropic.com/legal/commercial-terms), and the Service Specific Terms (https://www.anthropic.com/legal/service-specific-terms). The beta status is worth knowing if you plan to use EFS as your route to customer-managed keys on Claude Platform, which let Anthropic encrypt your data with a key held in your own key management service.